**Getting modal editing keys back**

Twenty years of Vim have trained Yuki's fingers, and she wants the same editing style when typing prompts in Claude Code on her new laptop. She remembers a quick toggle called `/vim`, but it does nothing useful on her fresh install. That command was removed in Claude Code v2.1.92.

Vim-style editing itself is still there; only the way to reach it has moved. The switch now lives in the configuration interface. Yuki types the following and then goes to Editor mode:

```
/config
```

The Editor mode setting toggles between Vim and Normal editing modes. A colleague who borrows her setup and prefers ordinary typing follows the same path, `/config` → Editor mode, to return to Normal.